**I'm new to all this. I'd love for Claude to work with the apps and databases we already use at my company. Is there a way to connect them?**

Plugins are the route that Anthropic's Claude partners page describes. According to Anthropic, Claude can work with your tools, databases, and applications, and doing so lets it give you more relevant responses. The plugins are powered by the Model Context Protocol, usually shortened to MCP. Anthropic offers a variety of plugins to choose from. The partners page at claude.com/partners lists Plugins as its own category, separate from the cloud partners AWS, Google Cloud, and Microsoft and from its two partner directories.